Custom visuals, the diagrams and charts Claude renders inline in a response, can be changed as the conversation continues. Claude can update the existing visual or rebuild it. A user asks for an adjustment the same way they would ask Claude to revise text, with a message such as "make the chart show monthly instead of yearly" or "add a third option to the comparison." The feature is in beta on web and desktop, in chat and Cowork.